**When a Claude Tag Bundle update drops three repositories and adds one, and the add is blocked for our organization, are the three still dropped?**

No, all three stay in the Bundle. The Claude Tag API (beta, Claude Enterprise only) doesn't apply part of a request. For an organization with restricted changes, meaning one that can't add repositories, plugins, credentials, or domain entries to a Bundle, a replacement that both adds and removes is refused whole. Plugin lists behave the same way as repository lists.

To get the removals, send a list that only removes. Most restricted organizations may do that, with two exceptions: a restricted compliance configuration gets `403` on every `POST`, and an organization that uses a customer-managed encryption key (CMEK) can get `403`. Removed items might be impossible to add back.